Elena, a technical writer who keeps her drafts in git, wants the bottom of Claude Code to show her branch plus how many files are staged and how many are modified. She doesn't know which git commands give those numbers.

The caching example for the Claude Code status line, a bar filled by a custom script, runs four commands whenever its cache is stale, meaning missing or older than 5 seconds:

```bash
if git rev-parse --git-dir > /dev/null 2>&1; then
    BRANCH=$(git branch --show-current 2>/dev/null)
    STAGED=$(git diff --cached --numstat 2>/dev/null | wc -l | tr -d ' ')
    MODIFIED=$(git diff --numstat 2>/dev/null | wc -l | tr -d ' ')
fi
```

First, `git rev-parse --git-dir` checks for a git repository. Then `git branch --show-current` returns the branch. The staged count is the number of lines from `git diff --cached --numstat`, and the modified count is the number of lines from `git diff --numstat`.